A developer who wants Claude Code to do more than it does out of the box, and to fit the way their own project is built, can get there by attaching MCP servers, which are programs that supply extra capabilities over the Model Context Protocol. Attaching them works because Claude Code ships with an MCP client built right into it, and that client is the part that talks to the servers.